The Claude Haiku family splits evenly in Anthropic's model status table for Anthropic-operated platforms. `claude-haiku-5-5` is Active (fully supported and recommended), with tentative retirement not sooner than October 7, 2027. `claude-haiku-4-5-20251001` is also Active, with tentative retirement not sooner than October 15, 2026. The other two are Retired, so requests to them fail. `claude-3-5-haiku-20241022` was deprecated on December 19, 2025 and retired on February 19, 2026, and `claude-3-haiku-20240307` was deprecated on February 19, 2026 and retired on April 20, 2026. Partner-operated platforms can differ.